# Pull request: failure and retry rules for Claude Sonnet 5.5 JSON calls (Python)

Our Claude API client gets JSON from Claude Sonnet 5.5 in two ways, and this change defines failure for both.

**Structured outputs path.** Structured outputs return JSON matching a schema. A `stop_reason` of `"max_tokens"` now fails the call and triggers a retry, even when the text is valid JSON. Claude Sonnet 5.5 occasionally thinks up to the limit at `low` and `medium` effort and almost never at `high` or above. `max_tokens` now covers thinking plus JSON, capped at our spend for one attempt.

**Prompt-requested path.** This answer is one record per line. `text` is built from `text` blocks only.

```python
import json

def last_run(text, stop_reason):
    if stop_reason == "max_tokens":
        return None
    decoder = json.JSONDecoder()
    run, prev_end, i = [], 0, 0
    while i < len(text):
        if text[i] in "{[":
            try:
                value, end = decoder.raw_decode(text, i)
            except ValueError:
                i += 1
                continue
            if text[prev_end:i].strip(" ,\r\n"):
                run = []
            run.append(value)
            prev_end = i = end
        else:
            i += 1
    return run or None
```

The function attempts a parse at every `{` or `[` and jumps past each parsed value, so nested values aren't counted alone. Anything other than spaces, commas or line breaks between values starts a new run, and the final run is kept. For a single-value answer, the caller takes the last element.

The old slice from the first `{` to the last `}` is removed, because it would also capture the draft that Claude Sonnet 5.5 occasionally writes first.

The caller checks for expected fields and retries once if they are missing. In Anthropic's testing, this approach made nearly every response usable and left accuracy unchanged.